For a few weeks, a mortgage calculator site switches off the multi-step delegation its advisor agent uses, expecting only an on/off flag to change while the rest of that setting stays put.

Claude Managed Agents (beta) handles this differently. The agent's `multiagent` block controls how it hands work to other agents. Updates merge when the stored block and the update both have the `multiagent_20261001` type, but a setting that arrives with a new `type` replaces the stored setting, and the fields it omits fall back to their defaults. In Python:

```python
client.beta.agents.update(
    agent.id,
    version=agent.version,
    multiagent={
        "type": "multiagent_20261001",
        "workflows": {"type": "disabled"},
    },
)
```

Here the stored `workflows` setting is swapped out entirely, while the unmentioned `subagents` setting keeps its value. A developer who wants the old `workflows` fields back later should keep a copy of them before sending this.